**Design note: credentials for a macOS note-taking app that uses Claude**

*Context.* We want a Mac app, written in Swift, to summarize notes by calling the Claude API straight from the user's machine. We do not want to run a proxy server or put an API key inside the app.

*Options.* The authentication options on Claude Platform include CLI sign-in, Workload Identity Federation, App Attest and API keys. App Attest is the one made for iOS and macOS apps that call the Claude API directly from the device, so it fits this design.

*Decision.* Release builds authenticate with App Attest. Each installation uses Apple's App Attest service to prove that it is a genuine, unmodified build of the app we registered. Anthropic then issues that device a short-lived access token, and usage is billed to our workspace.

*Where it is configured.* The setting lives in Claude for Foundation Models, Anthropic's Swift package for Apple Foundation Models. We create an app integration in the Claude Console, copy its client ID (`clid_...`), and pass that ID to `.appAttest(clientID:)`.

*Constraints we accept.*
- The package is in beta. It requires the OS 27 betas, and its APIs might change during the beta.
- App Attest authentication is available only for requests sent to the Claude API at `api.anthropic.com`.
- Tokens expire after 1 hour and can only send messages and count tokens. The package requests new tokens as old ones expire.
- Hardware without a Secure Enclave cannot perform App Attest.
- A token identifies our app, not the person using it, so per-user logic such as usage limits belongs in our own code.